**Preloaded images and sandboxes that won't launch**

A shipping terminal's operations team loads container images onto its Kubernetes nodes ahead of time, so workloads don't have to download them. Its cargo-planning agents run on self-hosted Claude Managed Agents 0.16.0. In a staging upgrade to 0.20.0, no sandbox started, although the images were present on every node.

Clusters with preloaded images need one setting when they upgrade from 0.16.0 or earlier. The value `image.pullPolicy` must be `IfNotPresent`:

```yaml
image:
  pullPolicy: IfNotPresent
```

This goes in the sandbox values files, such as `cma-values.yaml`, and it must appear in each one. The terminal keeps two such files, so the team edits both. Without the setting, sandboxes don't start on a Kubernetes deployment that relies on images already on its nodes.